After a grant has been put to work, the funder needs to see how results and spending compare with what the award letter set out. Claude can draft that comparison goal by goal and budget line by budget line. The numbers come from the nonprofit's own documents, each with a citation, and calculated numbers appear with the work behind them, so staff can check the draft against their records. The skill for this job is /grant-reporting, in the Claude for Nonprofits plugin for Claude Cowork.